Field technicians at a telecom provider consult a chat assistant on Claude about installation procedures. Its persona is defined, but the developer notices that nothing in the prompt says how it should conduct itself, for instance when a question is vague.

A role prompt can spell out explicit rules for interaction. AcmeBot, Anthropic's example of an enterprise chatbot for the fictional AcmeTechCo, lists three in the user turn, after the user's query:

```text
Your rules for interaction are:
    - Always reference AcmeTechCo standards or industry best practices
    - If unsure, ask for clarification before proceeding
    - Never disclose confidential AcmeTechCo information.
```

One rule says what answers should draw on, another says what to do under uncertainty, and the third sets a prohibition. The telecom developer can borrow the form, naming his own company's standards and keeping the instruction to ask before proceeding when unsure.